**Skipping analysis when the answer is already known**

Spawning a subagent to search train transcripts adds nothing if the next edit is settled. Say the previous eval run on a Claude-powered app produced a result that points straight at one fix, or the user asked for a particular fix by name. The hill-climbing round then goes without its analyzer subagent, the helper that normally proposes changes, and the session running the loop writes `vN/change.md` itself.